Ai-jen Poo, president and co-founder of the National Domestic Workers Alliance (NDWA), described domestic work as a "wild west" with no clear work agreements and little job security. "Every time you're asking for something, you are risking potentially losing your job," she said in Anthropic's case study. NDWA had spent decades responding with know-your-rights trainings, sample contracts, and one-on-one guidance, but those resources could not always reach a worker at the moment of greatest need, alone and often late at night.